Up to 30 days is how long data inside Claude's server-side sandbox containers is kept. The period covers everything processed in the container environment: files uploaded to it, artifacts left by running code, and the outputs that result. These containers are where the Claude API's code execution tool, named `code_execution` in a request's tool definition, does its work.